A developer is sorting old activity records for a retrospective on a finished design project. He wants to separate people who merely opened it from those who read one file or asked to take a copy away.

The older records are `design_project_viewed` activities from the Compliance API feed (`GET /v1/compliance/activities`). The type is retired and Claude Design content reads are no longer recorded, but events from its active period may still appear. Their `surface` field gives the kind of read:

- "project": the project was opened.
- "project_data": its full contents were read or made readable.
- "file": one of its files was read.
- "version": a saved version of its files, including their contents, was read.
- "export": an authenticated export of its contents was requested.

Browsing version history, which lists names without contents, was not recorded, so his totals will not include it.